Claude 2.1 was trained, according to Anthropic's December 2023 account, using large amounts of feedback on long document tasks that users find valuable. One example Anthropic gave was summarizing an S-1 length document. The training data included real tasks performed on real documents, and the model was trained toward two goals: making fewer mistakes and avoiding the expression of unsupported claims.